A reliability engineer wonders whether a merged plant dataset can replace her raw sensor files entirely. She needs rapid readings and values exactly as they were logged.

In Anthropic's Claude for Manufacturing plugin, the data-consolidate skill is the foundation layer. Data-dependent skills read its dataset by default instead of going back to raw sources, and it is the only place where sources are joined and their key mismatches classified.

The skill says "by default" is exact, not a hedge. Three skills also read a raw export, and it says they are right to, for two reasons: the consolidated dataset carries no high-frequency sensor trace, and a normalized value is not always the value as recorded. Those are the engineer's two needs, so her raw files still matter. The details are in `shared/contracts/consolidated-dataset.md`, under *What this dataset is authoritative for*.